**Q: Where did the data in The 2026 State of AI Agents Report come from? Who actually got asked?**

The data comes from a survey that Anthropic ran in partnership with the research firm Material. Together they surveyed over 500 technical leaders in the United States, drawn from a range of company sizes and industries. The survey had two aims: to understand how organizations were using AI agents at the time, and to learn where those leaders saw opportunity in 2026. AI agents, in the report's sense, are systems that reason through problems, make decisions and take action autonomously. Because the respondents were technical leaders based in the United States, the findings reflect the views of that group.